Two nearly identical patent abstracts go through a summarizer seconds apart, both to Claude Opus 4.7. The logs show prioritized handling for the first and ordinary handling for the second. The developer suspects a configuration bug, since the firm's contract for reserved Claude API throughput is still active.

An existing Priority Tier commitment does not mark all traffic as priority. Anthropic decides the assignment when handling each request, looking at whether the organization has sufficient Priority Tier input tokens per minute and output tokens per minute. A request without sufficient capacity proceeds at standard tier, the default tier with best-effort availability. A burst of long filings can therefore use up the committed capacity, and the next summary falls back automatically.

The `usage.service_tier` field in each Messages API response confirms which tier was assigned. Service tiers are legacy, and new Priority Tier commitments cannot be purchased to widen the allowance.